Only the traffic moves when a platform on Claude Platform takes a customer off Enterprise Frontier Safeguards (EFS) and plans to serve them with zero data retention (ZDR). The removal step used for other customers doesn't apply in this case, and the customer's user profile keeps what was set on it for EFS. The reason is that ZDR is covered by the very same marker as EFS, the eligibility mark.